**Worked example: reading the response of a Claude Tag Slack channel update**

The beta Claude API endpoint Update Slack Channel (`POST /v1/organizations/claude_tag/slack_channels/{id}`) replies with a `BetaClaudeTagSlackChannel` object. This object represents a Slack channel set up for Claude Tag, with either the settings it stores or, with `include_inherited`, the settings that apply in it. Here is part of an example 200 response, with `sources` omitted:

```json
{
  "id": "id",
  "created_at": "2019-12-27T18:11:19.117Z",
  "settings": {
    "enabled": true,
    "environment_id": "environment_id",
    "guest_policy": { "type": "allow" },
    "instructions": "instructions",
    "model": "model",
    "reply_mode": { "type": "automatic" }
  },
  "slack": {
    "channel_id": "C0456EFGH",
    "workspace_id": "T0123ABCD"
  },
  "type": "slack_channel",
  "updated_at": "2019-12-27T18:11:19.117Z"
}
```

Start at the top level. The object has an `id`, two timestamps (`created_at` and `updated_at`) and a `type` of `"slack_channel"`. The nested `slack` object locates the channel with a `channel_id` and a `workspace_id`.

Next, look at `settings`, which lists six entries. Two of them, `guest_policy` and `reply_mode`, are objects with a `type` field; the example shows `allow` and `automatic`. The other four are `enabled`, `environment_id`, `instructions` and `model`.

The full response also includes `sources`, keyed by the same six setting names. Five of its entries are single objects, while `instructions` is an array of them:

```json
{
  "model": {
    "slack_channel_id": "slack_channel_id",
    "type": "slack_channel"
  },
  "instructions": [
    { "slack_channel_id": "slack_channel_id", "type": "slack_channel" }
  ]
}
```